Tokens for a dozen carrier and supplier accounts power a florist network's delivery agents. The team's operations lead would rather not see those values in the agent server's database, since the company already runs a dedicated tool for holding keys and passwords.

Self-hosted Claude Managed Agents has an optional secret manager feature for this, and the hosted service does not. With it, the server stores the secrets of new vault credentials in your own secret manager instead of the database. The word "new" matters for planning: set the feature up before creating the carrier and supplier credentials. Removal also deserves attention. If deletion in the secret manager fails, an archive or delete request still succeeds, so check the server's log for a failed removal with the credential's ID and delete that secret yourself.